A general counsel (GC) who wants quick portfolio status or a deep dive on a single matter, an Associate GC or Deputy GC handling portfolio oversight and board reporting rollups, and an in-house litigation counsel doing intake, triage, status, history and briefings are all served by the same tool. These three roles are the intended audience listed in the README of `litigation-legal`, Anthropic's Litigation Counsel Plugin in the anthropics/claude-for-legal repository.